**I want my server to live at some path other than `/mcp`. Is changing the URL setting enough?**

It depends on the language. In the example servers of the Model Context Protocol (MCP) authorization tutorial for protocol revision 2026-07-28, a URL path other than `/mcp` means the route has to change too. In TypeScript, the route is the path given to `app.all`. In Python, it's the `streamable_http_path` argument of `mcp.run`.

The C# example needs no separate edit, because it takes the route from the server URL:

```csharp
var mcpServerUrl = "http://localhost:3000/mcp";
var mcpPath = new Uri(mcpServerUrl).AbsolutePath.TrimEnd('/');
// ...
app.MapMcp(mcpPath).RequireAuthorization("mcp:tools");
```

Changing `mcpServerUrl` there moves the route with it.